A team finds the bug that was altering earlier messages in its Claude API chat histories, ships a patch, and sees one existing conversation keep failing. That outcome is expected. The stored history still contains the edit, so the thinking block that follows it still fails the prefix check, which looks at what precedes the block. Sending that history again gives the same result each time: a 400 `invalid_request_error` stating that the `thinking` block "is bound to a different conversation."